A QA engineer is trying out a link between Claude and his work record for a month. He has two practical questions: whose information comes back when he asks something, and how he switches the link off if he stops using it.

The listing for the Find Your Great connector on the Claude marketplace covers both. Find Your Great records what a person worked on, decided and changed, and the connector lets Claude read that record through tools. According to the listing, every tool is scoped to the account that authorized the connection, so it can never read another member's data. In his case, the authorizing account is his own. To end the trial, he goes to Settings → Connections, where access can be revoked at any time.